**Q: Must I go through the planner to explore data in IDMC?**

No. The Informatica Data Exploration MCP server, a plugin in the Claude marketplace, sits one layer below the planner MCP. The planner layer is where a whole plan gets run. A caller that already knows it wants to explore data, rather than run a whole plan, can invoke discovery directly through the Informatica Data Exploration server. For example, an agent whose only goal is to see the contents of a dataset or to query MDM (master data management) golden records in Informatica's IDMC can call this server, which wraps Informatica's CLAIRE data-exploration agent, without starting from the planner.